**How to hand off a task to Claude Opus 4.7 in Claude Code**

Anthropic's April 16, 2026 guidance is to treat Claude Opus 4.7 as a capable engineer you delegate to, and less as a pair programmer you guide line by line. These steps apply that advice.

1. **Write the whole task in the first turn.** Include your intent, the constraints, the acceptance criteria and the relevant file locations. Anthropic warns that ambiguous prompts revealed piece by piece over many turns tend to lower token efficiency and, sometimes, overall quality.

2. **Say whether you want parallel subagents.** Subagents are agents to which the model delegates work, and Opus 4.7 spawns fewer of them by default than Opus 4.6. If your task benefits from parallel ones, spell that out. Anthropic's example wording is:

```
Do not spawn a subagent for work you can complete directly in a single response (e.g., refactoring a function you can already see). Spawn multiple subagents in the same turn when fanning out across items or reading multiple files.
```

3. **Batch your questions.** Each user turn adds reasoning overhead, so cut the number of interactions the task requires and supply the context the model needs to keep moving.

4. **Consider auto mode.** Where you trust the model to execute safely without frequent check-ins, auto mode cuts cycle time. Anthropic calls it an especially good fit for long-running tasks whose full context was provided up front. As of April 16, 2026, it was in research preview for Claude Code Max users and was toggled on with Shift+Tab.

5. **Arrange to be told when the work ends.** Ask Claude to play a sound on finishing a task, and it can create its own hook-based notifications.